**What controls how often sandboxed commands prompt in Claude Code**

The frequency of approval prompts for sandboxed Bash commands in Claude Code is a separate matter from the sandbox's limits. Whether you keep reviewing commands with regular permissions or see fewer prompts with auto-allow, the restrictions on writing and connecting stay identical. The setting that picks between those two levels of prompting is called the sandbox mode.